It is the week before prospective buyers get access to a company sale, and Priya, a junior analyst at an investment bank, has a long list. She has to lay out the folders, bring in the right people, find certain documents, keep up with buyers' questions and check that everything is ready.

Her team uses Datasite, a virtual data room (an online workspace for M&A deals), and the Datasite plugin for Claude covers each item on her list. With it, users can set up folder structures, invite users, search documents, track buyer Q&A and audit data room readiness. All of this is done through natural language, so Priya writes ordinary requests to Claude, such as "Search the data room for the lease documents" or "Where does the buyer Q&A stand?"